**What stays constant as an MCP extension matures**

An implementer can look up any Model Context Protocol (MCP) extension on the MCP website's extensions page, where a listing with the current stage is mandatory. For a Beta extension, the entry also shows its intended destination, either Stable or the core specification. Two further things do not vary with maturity: the required tie to a Working Group or Interest Group, and SEP-2133's terms on licensing, contributor license grant, trademark and antitrust. These are the every-stage requirements of SEP-3392, created 2026-09-25.